Leaving for a new post, a museum curator has two wishes: a guest scholar's access to an exhibition plan should end on a set date, and her successor should own the file. The google-drive-api skill in Anthropic's claude-tag-plugins repository gives the Google Drive API v3 rules for both.

A permission has a `type`, which is `user`, `group`, `domain` or `anyone`, and a `role`, which is `owner`, `organizer`, `fileOrganizer`, `writer`, `commenter` or `reader`. An `expirationTime`, written in RFC 3339 format, can be set only on `user` or `group` permissions whose role is not `owner`. The scholar therefore needs something like a `user` permission with the role `commenter`; a `domain` or `anyone` permission cannot take an expiry.

Transferring ownership requires both `transferOwnership=true` and `role=owner`:

```
POST /files/{fileId}/permissions?transferOwnership=true
{"type": "user", "role": "owner", "emailAddress": "user@example.com"}
```